**Why sharing may or may not work out of the box**

Users on a Claude Team plan have sharing of skills with specific colleagues switched on from the start, as do users on an Enterprise plan where no skills preference has been set. In an organization with HIPAA readiness or another regulated configuration, skills and their sharing begin disabled until an admin turns them on under Organization settings > Plugins & skills, "Policy" tab. Sending an item to a whole group also starts disabled and needs an admin. The toggles involved are Skill sharing and Share with groups.